An application that sends messages and also counts tokens on Claude Platform on AWS needs two IAM permissions in the `aws-external-anthropic` namespace. Token counting at `POST /v1/messages/count_tokens` is checked against `CountTokens`, and message creation at `POST /v1/messages` is checked against `CreateInference`. When auditing either call in CloudTrail, look among Data events (data-plane operations), because neither is classed as a Management event.